A platform lead, Ngozi, is upgrading a framework across a dozen services. She has been launching Claude Code cloud sessions one after another from the Code tab in Claude Desktop and keeping a spreadsheet of which session covers which service.

A project is the better fit when a single body of work calls for many cloud sessions. In a project, Claude starts the sessions and tracks them, and Ngozi directs all of it from one conversation. The launching and bookkeeping she was doing by hand move to Claude.

A single cloud session, which runs on Anthropic-managed infrastructure by default, still suits one long task such as a migration or a test suite. Her upgrade is one effort that needs many sessions, which is the case a project is meant for.